**Decision guide: direct search or the Chamelio agent?**

Claude can do three things through the Chamelio connector: search a legal team's contract repository, track and start legal requests, and pass complex questions to Chamelio's AI legal agent. For a question about contract content, the choice is between the first of these and the third.

**When the contract's name is known,** ask Claude to search for it by name. Claude can then read the contract's extracted fields, its summary and its attributes.

**When the name is unknown but a detail is known,** ask for a search on structured fields, which is the second way the connector finds contracts.

The tools whose names concern documents and search are `search_documents`, `global_search`, `get_document`, `get_signed_documents`, `download_file`, `list_document_types` and `list_org_fields`.

**When the question spans several contracts,** Claude can delegate it. Chamelio's listing on the Claude marketplace names multi-contract questions as work to hand to the Chamelio agent.

**When contracts need to be compared,** the same route applies, because the listing names comparisons as work for the agent too.

Three tools carry the agent's name: `ask_chamelio_agent`, `follow_up_with_chamelio_agent` and `respond_to_agent_approval`.

The difference between the routes lies in who does the work. In a direct search, Claude finds contracts and reads their data itself. In a delegation, Claude hands the question to the agent that Chamelio provides.